**Three commitments from Anthropic under the MCP tunnels shared responsibility model**

The shared responsibility model splits the security work for MCP tunnels on Claude Platform (research preview) between Anthropic and the customer. An MCP tunnel connects a workspace to private Model Context Protocol (MCP) servers. Anthropic takes three items. It handles tunnel access control. It validates your CA certificate before connecting to your proxy, the routing component that runs inside your network. It also ensures that Claude only sends requests to tunnels owned by your organization.